A logistics team describes all of its data with ArkType, while a neighboring team prefers Effect Schema. Both want to give Claude tools, and neither wants to adopt another validation library just to describe tool inputs.

For them the right helper in the Anthropic TypeScript SDK is the beta `betaStandardSchemaTool`. It lets any schema library that implements Standard Schema define a tool's input schema, and that group includes Valibot, ArkType, Zod, Effect Schema and others. Each team passes its own schema as `inputSchema`, next to `name`, `description` and `run`.

```ts
import { betaStandardSchemaTool } from '@anthropic-ai/sdk/helpers/beta/standard-schema';
```

One check comes first. When a schema doesn't implement `~standard.jsonSchema`, the team has to pass the `jsonSchema` option as well. The SDK's `betaStandardSchemaOutputFormat` helper follows the same rule.